Describing one test case for a skill in Anthropic's skill-creator plugin takes a task, a picture of success and some checkable statements. The task to execute goes in `prompt`; success is described for human readers in `expected_output`; verifiable statements such as "The output includes X" or "The skill used script Y" go in `expectations`. Input files, if any, are listed in the optional `files` field with paths relative to the skill root, such as `evals/files/sample1.pdf`, and a unique integer `id` identifies the case. Together these make up one item of the `evals` array in `evals.json`.